Sofia maintains a property viewing app on Android and is reviewing a pull request ahead of the next update. The code for entering a video call looks thorough, but she wants to know what should happen on the way out and what to verify before shipping.

The Meeting SDK Android runbook in the partner-built Zoom plugin for Claude has a check for cleanup and upgrade posture with three items. The app should leave the meeting and release SDK resources cleanly. It should remove listeners and subscriptions during component or app teardown, which is when a screen or the app shuts down. The team should also re-check quarterly version enforcement windows before release updates.

Sofia looks for the leave, release and listener removal code in the pull request, then adds the version enforcement check to the team's release routine.